**A TypeScript import that fails on `SeverityNumber`**

A code-review bot uses the Anthropic TypeScript SDK with OpenTelemetry tracing. To ship spans to an observability platform, its developer imports `@opentelemetry/exporter-trace-otlp-http` and gets "Named export 'SeverityNumber' not found".

Package versions are clashing. Starting at version 0.300.0, the exporter requires a newer `@opentelemetry/api` than `@opentelemetry/sdk-trace-node` permits. There are two ways out.

To stay on `@opentelemetry/sdk-trace-node`, install an older exporter:

```bash
npm install @opentelemetry/exporter-trace-otlp-http@"<0.300"
```

To run the latest exporter, remove `@opentelemetry/sdk-trace-node` and use these packages in its place:

```bash
npm install @opentelemetry/api @opentelemetry/sdk-trace @opentelemetry/context-async-hooks @opentelemetry/core
```

After the second route, set up the tracer provider, the object that creates spans and passes them to the exporter, and register it before the first Claude call that should be traced.